Recreating access and configuration is part of leaving a first-party Anthropic organization for the AWS-billed platform. The old workspaces stay behind, so new ones have to be created. The old API keys stay behind too, so applications need to change how they authenticate. Settings made in the Claude Console aren't transferred either. The cause is that Claude Platform on AWS gives you a new organization, separate from the existing one, with its own authentication.